**Worked example: from first scan to first patch**

Maya maintains a web service and has the Claude Security plugin installed in Claude Code. She wants a vulnerability report and fixes for whatever it finds.

Her working tree has uncommitted edits and a few untracked files. Because she wants patches later, the tree must be clean, so she could commit everything or stash it until the scan ends. She stashes from her shell:

```bash
git stash -u
```

She starts Claude Code in the repository and works in auto mode, where the plugin performs best because the scan can proceed without a permission prompt at each step. Entering `/claude-security` opens the menu of jobs, and she picks **Scan codebase**.

The plugin reads the repository, then offers the whole repository or a focused area. Unsure, Maya answers "I don't know", and the plugin selects a sensible default for the repository's size. Nothing has run yet. A scan may take a while and use a significant number of tokens, so she confirms only when she can leave Claude Code open until it completes.

She is in a terminal session on Claude Code v2.1.292 or later, so the plugin's live view, which is on by default, opens with a live map of the code. She also follows the stages with `/workflows`. The results land in a timestamped directory in the folder where she started Claude Code.

Next she runs `/claude-security` again, picks **Suggest patches**, and chooses two findings. The reviewed patches appear in the report's `patches/` folder, unapplied. She reads each patch's note, then applies each with `git apply` from the repository root, giving each patch its own pull request.